"Can't verify this document" is a sensitivity label blocking message in Claude for Excel, PowerPoint, and Word on Enterprise plans. It means that Claude cannot read the document's Microsoft Purview label, for example because the document is password-protected. Select "Try again" if the screen has that option. On the web, open the document in the desktop app. Otherwise, use a different document or ask the admin.